Time-sensitive information is something Anthropic's core quality checklist asks authors to keep out of an Agent Skill, the instructions and supporting files that Claude reads starting from `SKILL.md`. The check is meant to be made before the Skill is shared. It has a single exception: content of this kind may remain if it is placed in an "old patterns" section. A Skill passes either by containing no such material or by confining it to that section.